**Q: My CFO wants to know why the numbers moved, not just by how much. I assumed the Finance plugin in Claude Cowork only did journal entries. Is there anything for this?**

The plugin goes beyond journal entries. The Finance plugin for Claude Cowork includes a skill called `/variance-analysis`, which decomposes financial variances into their drivers. Its output includes narrative explanations and waterfall analysis, so you get a written account of what caused the movement along with the breakdown. It sits alongside `/journal-entry`, which prepares entries with debits, credits, and supporting documentation, as one of the plugin's close-week skills. For the question of why a figure changed, `/variance-analysis` is the one to use.